**Does Curative use a Claude agent on the sales side as well, or only for provider contracts?**

It has a sales agent too, named Brad. According to Anthropic's November 10, 2026 article on the health insurer, Brad is based on Claude Opus and helps sell Curative's health plan to employers, mainly through brokers. It follows up with brokers on each quote. Brad also helps underwriters move faster by pulling employee data out of spreadsheets that they used to scrub by hand. Provider contracts are handled by a different agent, Gwen.